**Running an Agent SDK hook for an MCP server's tool**

To make a Claude Agent SDK hook fire on a tool supplied by an MCP server, start from your `mcpServers` configuration and find the key you gave that server. Spell that key according to the MCP tool naming convention, put `mcp__` before it, and follow it with two underscores and the action. Tool hooks such as `PreToolUse` and `PostToolUse` compare their `matcher` string against the tool name, so the string you have assembled is what goes in that field, whether you use Python or TypeScript. The resulting form is `mcp__<server>__<action>`.